Three consequences follow when a brief is filed, as Anthropic's litigation tooling explains them to non-lawyers. The filed document enters the record. The client is bound by the facts and arguments it asserts. And the signature carries a certification under Rule 11 or an equivalent rule. Claude is instructed to spell these out to a non-lawyer user at the filing step, as part of the pre-filing gate in brief-section-drafter, a skill in the litigation-legal plugin of the claude-for-legal GitHub repository.